Wen's release bot connects to Claude Code through `claude mcp serve` and runs `npm test; echo DONE` in the background, treating `DONE` as the finish marker. The log grew huge, and calling the server's `Read` tool with only `file_path` now returns the first page or fails on the size limit. The marker is at the bottom, out of reach.

Passing `offset` and `limit` as well works at any file size. With `file_path` set to the result's `backgroundOutputPath` value (Claude Code v2.1.295 or later), the bot does this:

1. Call `Read` with `offset` and `limit` both set to `1`, and take `totalLines` from the result.
2. Call `Read` again with `offset` set to `totalLines` minus nine and `limit` set to `10`.
3. Look for `DONE` in the last ten lines, which the second call returns.